**How to check the wording of a portfolio-rebalance-review output**

These checks test a finished review against the Output rules of the portfolio-rebalance-review skill in Anthropic's Claude for Financial Advisors plugin.

First, count the sentences in the Executive Summary. There should be three or four, written for the advisor, covering where the household stands against its reference (its IPS targets or model portfolio, for instance) and the one or two differences that matter most.

Second, look for judgments. Each difference should be framed as within or outside the reference and never called good or bad. A figure lacking a reference should read "no stated reference on file", so "typical" or "high" in that spot breaks the rule.

Third, read what the summary says about a draft rebalance plan, if one was produced. It should say the plan follows and which sleeves, or portions of the allocation, it addresses. Remarks on how well the changes would work or what they would cost don't belong there.

Fourth, check the label on any wealth projection. This optional further read comes from the analytics platform's projection read and consists of percentile bands simulated from forward assumptions. It must be labeled a hypothetical range, never a forecast or a plan result.

Fifth, if the draft plan was exported to Excel, inspect cells whose text begins with `=`, `+`, `-` or `@`, such as a security name or note taken from a pasted or uploaded holdings list. Each must be a text cell, made with a leading apostrophe or the writer's explicit string type, and never a formula.

Finally, before the advisor shares any of the summary with a client, the skill says to run it through /compliance.